The QuickStart accounting plugin for Claude has a stated audience: early-stage tech startups. Its Claude marketplace listing also addresses what happens when such a company gets larger, saying that there is a path to NetSuite. The listing puts both points in a single line: "Built for early-stage tech startups, with a path to NetSuite as you grow."